**Q: What results did Parcha and its clients get after adopting the Claude Agent SDK?**

Anthropic's customer case study reports that compliance processes which previously required months of custom development now deploy rapidly with institution-specific configurations. Parcha's workflows adapt to each financial institution's unique requirements while maintaining rigorous standards. Because the product adjusts dynamically to each customer's due diligence process, Parcha can serve more types of customers in a more self-serve way. For Parcha's clients, which are banks and fintechs, the case study states three benefits: faster onboarding, stronger security, and the ability to innovate without regulatory friction.